**`BetaSelfHostedWork`: the work item**

`BetaSelfHostedWork` is the Claude API's beta resource for a work item, meaning one unit of work in a self-hosted environment. Work items are queued on two occasions: when a session is created, and when a long-dormant session receives new messages. The environment worker, which is available pre-built in the SDKs and CLI, polls for work items and executes them in a self-hosted sandbox.